**The model is only reading web pages through the Python SDK's browser toolset. Surely page titles and URLs are harmless to save and pass along?**

They aren't. With Anthropic's `browser_toolset_20260801`, the pages the model visits steer what it does. A page can try to aim the browser at internal services, pull files off the host, or set off consequential actions.

Treat whatever comes back from a page as untrusted, and that covers titles, URLs, file names and downloaded files. Never execute it, never store it as trusted, and never forward it without checking.

URLs deserve extra attention because they are not redacted. Both the model and your `confirm` approval callback receive them whole, including any embedded credentials and `data:` bodies.